Offering zero data retention (ZDR) to one of your customers on Claude Platform asks nothing of that customer, but it takes two actions from you after their eligibility check: marking them as eligible and separating their traffic. Marking needs the ID of the list version that you checked, so save that ID for every customer along with the date and the outcome. Without those two actions, ZDR isn't switched on by the first step alone, which is a match on Anthropic's ZDR eligibility list.